# Questions and answers: finding ID-JAG support for MCP Enterprise-Managed Authorization

An ID-JAG (Identity Assertion JWT Authorization Grant) is the token that an enterprise identity provider issues to an MCP client, which then exchanges it for an access token at the MCP server's authorization server.

**Which products are documented only for accepting ID-JAGs?**
Auth0, AuthPlane, Keycloak, Scalekit, Stytch and WorkOS AuthKit. The group documented for both issuing and accepting is Athenz, Descope, Janssen Project, Okta, Ping Identity and ThunderID.

**Does "documented only for accepting" prove that a product cannot issue?**
No. The extension's implementation table is not comprehensive and captures only documented support. A blank cell, or a vendor that is absent altogether, does not show that a role is unsupported.

**Can a server framework accept ID-JAGs?**
Yes, and two examples carry pre-release labels. Cloudflare's `workers-oauth-provider` has offered an experimental `enterpriseManagedAuthorization` option since version 0.7.0. FastMCP accepts ID-JAGs in version 4.0 and later, as a beta.

**What does "early access" mean in practice?**
The feature is gated by plan, environment or request. Scalekit illustrates it: accepting ID-JAGs is an early access feature of its Enterprise plan, and Scalekit enables Cross App Access (XAA) for each workspace on request.

**Where else are implementations listed?**
The Cross-App Access directory on oauth.net, at `https://oauth.net/cross-app-access/`, is a community list that also includes requesting applications. Support among MCP clients is tracked in MCP's client matrix. That support varies by client, and extensions are opt-in and never active by default.